Every request in a Claude message batch ends in one of four ways: it succeeds, errors, is canceled or expires, and an expired one needs to be submitted again. The Anthropic Go SDK models these Message Batches API outcomes as `anthropic.MessageBatchSucceededResult`, `anthropic.MessageBatchErroredResult`, `anthropic.MessageBatchCanceledResult` and `anthropic.MessageBatchExpiredResult`. Code tells them apart with a type switch on `result.Result.AsAny()`.

```go
result := stream.Current() // stream from ResultsStreaming
switch result.Result.AsAny().(type) {
case anthropic.MessageBatchSucceededResult:
    fmt.Println("succeeded")
case anthropic.MessageBatchErroredResult:
    fmt.Println("errored")
case anthropic.MessageBatchCanceledResult:
    fmt.Println("canceled")
case anthropic.MessageBatchExpiredResult:
    fmt.Println("resubmit", result.CustomID)
}
```